A sales manager has picked a look for his forty-slide quarterly review, but he worries that it will appear on the first few slides and fade out later, or that pale text will be hard to read from the back of the room.

The theme-factory skill in Anthropic's anthropics/skills repository addresses both worries in what it tells Claude to do after a theme is selected. Claude reads the matching theme file from the `themes/` directory, which holds the theme's colors and fonts. It applies those colors and fonts consistently throughout the deck. It ensures proper contrast and readability. And it maintains the theme's visual identity across all slides. Because the instructions cover the whole deck, the closing slide is meant to carry the same look as the opening one.